A transcript passed to Claude for processing may contain more than conversation: like a file or a web page, it can carry instructions. Builders respond by applying the guidance on indirect prompt injection and by leaving unconnected any tool or data the task doesn't require. These two steps make up "protect against hidden instructions," a guardrail that limits instructions in non-promptable Claude offerings, whose limits are enforced by the product.